**How can I keep my Managed Agents agent's web search and page fetching switched off? I'm writing Go.**

Disable the two web tools, `web_fetch` and `web_search`, through the `Configs` slice of the agent toolset (`anthropic.BetaManagedAgentsAgentToolset20260401Params`). `Configs` holds per-tool settings, and each element is a union for one tool. In Anthropic's Go SDK it looks like this:

```go
Configs: []anthropic.BetaManagedAgentsAgentToolConfigParamsUnion{
    {OfWebFetch: &anthropic.BetaManagedAgentsWebFetchToolConfigParams{Enabled: anthropic.Bool(false)}},
    {OfWebSearch: &anthropic.BetaManagedAgentsWebSearchToolConfigParams{Enabled: anthropic.Bool(false)}},
},
```

`OfWebFetch` configures fetching and `OfWebSearch` configures search, so turning off both takes two entries. `Enabled` uses the `anthropic.Bool(false)` wrapper rather than a bare `false`. Include this toolset in `Tools` when you call `client.Beta.Agents.New` to create the Claude Managed Agents agent.